An operations coordinator at a nonprofit has a large export of raw donation figures. The board expects a clean workbook and a finished slide deck, and in past years producing both took her weeks.

Anthropic's on-demand webinar "How to transform work with Claude for Excel and Claude for PowerPoint" describes this path from start to finish. According to Anthropic, anyone can now move from raw data to polished, publication-ready outputs with Claude as a strong thinking partner. The word "anyone" matters for her, since she is not a finance analyst.

The webinar also makes a claim about time. Anthropic says Claude in Excel and PowerPoint helps users deliver publication-quality workbooks and slides "in hours, not weeks." That promise covers both things her board wants, the workbook and the slides. By watching the webinar, she can see how Claude in those two applications helps produce them.